A plain Messages API request with no `thinking` field still gets thinking from Claude Sonnet 5.6, because thinking is always on for that model. If the same request also carries a thinking budget, sets `temperature`, `top_p` or `top_k`, or forces tool use, Claude Sonnet 5.6 returns an error. Token counts rise by roughly 30 percent for unchanged text, even though the per-token price drops. A developer sees this set of differences when the starting model is Claude Sonnet 4.6, ID `claude-sonnet-4-6`.